**Q: If our shared EFS user profile gets restricted or banned, only the customer behind the problem is hit, correct?**

That's not how it works. When you serve end customers (your own customers) with Enterprise Frontier Safeguards (EFS) under a shared user profile, a restriction or ban on that profile affects every end customer it covers. Sharing comes up with non-promptable offerings on Claude Platform, where one user profile marked as non-promptable can cover all of the offering's end customers except those who must be eligible. If that profile covers fifty end customers, a ban on it reaches all fifty. Promptable offerings use a user profile per end customer, or two when the end customer serves Claude to its own customers, and their traffic shouldn't go under a shared profile.